The NOL (net operating loss) utilization calculation in the 3-statement-model skill's formula reference, in Anthropic's anthropics/financial-services repository, branches on pre-tax income (EBT). Its 80% cap is described as the post-2017 federal limit. Taxes cannot be negative, and losses create an NOL asset instead.

```
If EBT > 0:
  NOL Available = Beginning NOL Balance
  Utilization Limit = EBT × 80%  (post-2017 federal limit)
  NOL Utilized = MIN(NOL Available, Utilization Limit)
  Taxable Income = EBT - NOL Utilized
If EBT ≤ 0:
  NOL Utilized = 0
  Taxable Income = 0

Taxes Payable = MAX(0, Taxable Income × Tax Rate)
```